A school district's IT coordinator paused the agent that compiles attendance digests for the summer break. She is puzzled that Terraform still shows future run times for it and worries it will keep firing.

What she sees is `schedule.cron.upcoming_runs_at`, a read-only attribute of the `anthropic_beta_deployment` resource in the Anthropic Terraform provider. It is a list of strings holding up to 5 timestamps of upcoming cron occurrences. The list is non-empty for both active and paused deployments; for a paused one, it reflects what the schedule would do if the deployment were unpaused. Her timestamps therefore describe the schedule as it would run after unpausing.

The list becomes empty only once the deployment is archived, which is when `archived_at` is set.